**One proxy setup for the MCP Inspector's CLI and web client**

Proxy settings that work for MCP Inspector CLI connections to remote HTTP/SSE servers also work when those servers are opened from the web interface. Selecting a proxy is done with `HTTPS_PROXY` / `HTTP_PROXY` or their lowercase forms, and exempting hosts with `NO_PROXY`. On the web side, the component that honors these environment variables is the web client's backend.